The token that reaches a LiteLLM gateway under Claude Desktop single sign-on carries an `iss` claim, and the gateway's configuration has to hold the same value. In the default case that token is an ID token, so the value to copy is whatever was typed into the app's **Issuer URL** field, for example `https://login.microsoftonline.com/YOUR_TENANT_ID/v2.0` with Microsoft Entra ID. The setting that stores it, under `environment_variables` in `config.yaml`, is `JWT_ISSUER`.